**If an alert fired as part of an incident, does it show up in both the incident write-up and the alerts table?**

No, it appears once. The `oncall-handoff` skill's report template, from the claude-tag-oncall plugin in anthropics/claude-tag-plugins, has a rule worded "One home per item." An alert that belongs to an incident is counted under that incident and is not counted again in the alerts table. That table sits in the "Alerts and pages" section and lists monitors with the columns Alert, Count, Actionable? and Verdict. For this purpose, the template counts something as an incident only when there was a high-urgency page or a formal declaration.